Two people share on-call duty for a podcast-transcription service, and both want to hear about risky agent sessions with a link they can click. The service's agents run on self-hosted Claude Managed Agents.

The server's settings file handles this with a `mail` section for the SMTP server and a `console.url` value:

```yaml
mail:
  host: smtp.example.com
  from: cma-server@example.com
  recipients:
    - dana@example.com
    - omar@example.com
  username: mailer
console:
  url: https://cma.example.com
```

Each risk detection email is delivered to every address under `recipients`, so both engineers receive all alerts, and each can see the other's address on the message. The link inside the emails points to the address in `console.url`, where people open the console on the server; leaving it out produces alerts with no link. The SMTP password stays out of this file and is set as `CMA_MAIL__PASSWORD` in the server's environment.